Someone asking about an event from August 2026 is asking about a period beyond a June 2026 knowledge cutoff, the date where training data stops. Three Claude models numbered 5.5 have that cutoff: Claude Opus 5.5, Claude Sonnet 5.5 and Claude Haiku 5.5. Switching among them does not change how far the training data reaches, and a reply from any of the three about later events may be inaccurate.